# MCP App, MCPB or Local Stdio: Comparing Three Server Shapes

The `build-mcp-server` skill, the entry point of the mcp-server-dev plugin in the anthropics/claude-plugins-official repository, has Claude recommend one deployment model for a Model Context Protocol (MCP) server. Its default is a remote streamable-HTTP server. Three other shapes cover other cases.

| | MCP app | MCPB | Local stdio |
|---|---|---|---|
| What it is | A remote HTTP server plus UI resources, meaning interactive widgets rendered in chat | A local server packaged with its runtime | A script launched with `npx` or `uvx` on the user's machine |
| Where it runs | Usually remote; can ship as MCPB if the UI must drive a local app | The user's machine | The user's machine |
| Suited to | Custom layout, large searchable lists, visual content, live updates | Reading local files, driving a desktop app, talking to localhost services, OS-level access | Personal tools and prototypes |
| Next step | `build-mcp-app` skill | `build-mcpb` skill | Scaffold if the user insists, noting the MCPB upgrade path |

An MCP app is the choice when elicitation, the protocol's flat form for collecting input during a tool call, is too constrained. Its widgets include searchable pickers, charts, live dashboards and visual previews, and the skill says they are built once and render in both Claude and ChatGPT.

MCPB and local stdio both run locally but differ in distribution. Because an MCPB bundle carries its runtime, users need neither Node nor Python installed, and the skill calls it "The sanctioned way to ship local servers." A stdio script is marked as not recommended for distribution: users must have the right runtime, the author cannot push updates, and Claude Code plugins are the only distribution channel. Claude is told to present it only as a stepping stone.